**So here's our situation: we're a government body, but FISMA isn't the framework we're assessed under. We have our own national scheme. Are we shut out of the government provision for Specialized Access in Anthropic's Cyber Verification Program?**

No, FISMA is one of two routes. The Government Entities provision for Specialized Access accepts either a FISMA Authority to Operate with an annual independent Inspector General assessment against NIST SP 800-53, or an equivalent national scheme. The condition is that your scheme is equivalent.

An equivalent scheme satisfies the same three requirements as the FISMA route: Managed Devices and Malware Protection, Background Checks, and Incident Procedure. It reaches no further than those, and every other requirement, such as Single Sign-On and Organization Accounts or Offboarding, still applies to you.